**What to say when Claude Code's first answer isn't enough**

After a mediocre first attempt in Claude Code, ask for a fresh start: "Knowing everything you know now, scrap this and implement the elegant solution." For evidence, "Prove to me this works" has Claude compare how `main` and your feature branch behave. To have your own understanding checked before a pull request ships, write "Grill me on these changes and don't make a PR until I pass your test." These pushback prompts come from the Claude Code team, whose advice is to push Claude past its first solution.